**Some replies missed. Time for a workflow?**

*Tested my single Messages API request on last month's support tickets. Most replies were good, some weren't. Do I split it into multiple steps now?*

Not yet. Where replies miss, first improve what the single request contains: its instructions, the help articles it carries, and the example replies it gives Claude to follow. Do that work before moving up to a workflow, which is a series of requests that your code runs in a set order.

If the replies match your written definition of a good result, ship the single request and stop there. A workflow tends to cost more and keep customers waiting longer, so it's worth trying only when a test shows that the improved single request still falls short.